**Do I need to upload data first?**

*Q: I assume I have to give Claude a spreadsheet or dataset before it can make an interactive chart for practicing a formula. What file should I prepare?*

None. Getting Claude to build an interactive canvas for learning a formula on Claude.ai takes no files and no uploads. The wording of your prompt does the work. In the linear regression case, Claude hands you an empty scatter plot and you create the data yourself by clicking to place points. What matters is saying that you want to handle the thing: phrases like "mess with," "watch what happens," and "feel why" get you a blank canvas to fill rather than a pre-loaded demonstration.